**Live chat and email compared: how Tidio's Lyro agent handles each**

Tidio began in 2015 as a live chat tool and grew into an e-commerce customer service platform. Along the way it saw support teams losing enormous time to questions they had already answered. Its Claude-powered agent, Lyro, works across live chat and email, and Tidio CTO Marcin Gwizdała described the two channels as posing different problems in Anthropic's customer story.

| | Live chat | Email |
|---|---|---|
| When customers use it | When they feel the issue is easy | Mostly, in e-commerce, when the issue requires action |
| Typical examples | Login problems, system bugs, discount code failures | Returns ("I want to return, what should I do?") |
| What it demands | Quick responses | Deeper understanding, often triggering a specific business process |
| How Lyro responds | Answers within 5-20 seconds | Uses Claude's reasoning on complex issues that need specific actions |

Email is the harder channel by Gwizdała's account. "Emails contain multi-paragraph explanations and require more nuanced understanding," he said. "The problems are more complicated and convoluted." He pointed to one capability for this work: "Function calling in Claude models helped understand constraints and make plans." The story does not name the Claude model versions involved.

Tidio's own support team reached a 71% automation rate across all channels. Gwizdała said this did not lead to a smaller staff: "We didn't reduce our workforce. Our support agents now have more ambitious tasks than answering for the 341st time why someone cannot log in."